Each new hire on Yusuf's team spends part of the first morning copying connection details from a chat message so that Claude Code can reach the company's remote MCP server. Yusuf would like it to simply be there.

A Claude apps gateway managed policy offers `managedMcpServers` for this. Set in the policy's `code` or `cli` block in `gateway.yaml`, it provides remote MCP servers to every developer whom the policy matches. The servers appear alongside any that developers add themselves, so personal setups keep working.

Only `http` and `sse` servers are accepted under this key. It requires Claude Code v2.1.259 or later in two places: on the gateway server and on clients. An earlier client ignores the key, so a developer on an old version does not get the server. The Claude Code CLI is what enforces the key.